"Hosted on Azure" describes a kind of Claude in Microsoft Foundry deployment that the standard user profile setup doesn't cover. That setup (profiles in a Claude API organization, an organization link, and the `anthropic-user-profile-id` header) is for deployments hosted on Anthropic. With an Azure-hosted deployment, contact your Anthropic account team before you send any user profile IDs.